**Q: Which connectors come with regulatory-legal out of the box?**

The Regulatory Counsel Plugin in Anthropic's claude-for-legal repository ships with the general set of connectors defined in `.mcp.json`, and there are two of them. Slack lets it search messages, read channels and find discussions. Google Drive lets it search, read and fetch documents. Further regulatory feed connectors can be added when partner URLs are available, and direct RSS or email from regulators serves as the fallback.